A Claude Enterprise organization, a Team plan and a Claude Platform organization purchased directly from Anthropic can all sit under one company, each with its own users, admins and settings. In Claude centralized management (beta, Enterprise plans), each of these is called a child organization. The level above them stands for the company and its commercial relationship with Anthropic, and it holds identity providers, domain verification and the Business Associate Agreement (BAA) where one applies. That level is the parent organization.